**Quicker audits sound great for Charm Industrial's own books, but I assume the companies buying its credits don't get anything out of it?**

They do benefit, according to Anthropic's case study on Charm Industrial. Faster verification with Claude means that major corporations purchasing carbon removal credits receive their verified credits more quickly, which allows them to meet their sustainability commitments on schedule. A second benefit comes from improved data quality, which the case study says strengthens trust. Trust matters in this market because Charm Industrial's customers are paying for a removal product that they will never physically see, although it can be tracked and measured.